A craft brewery's batch planner asks the head brewer to confirm each ingredient order that Claude proposes. The Go code has grown in pieces, and the steps of each round now happen in no clear sequence.

Approval before a tool call is a case for the Claude Go SDK's manual tool loop, and every iteration follows one order:

1. Call `client.Messages.New`.
2. Append `resp.ToParam()` to `messages`, before handling any tool call.
3. Print the text blocks.
4. On `pause_turn` (a server-side tool reached its iteration limit), `continue`.
5. Unless the stop reason is `tool_use`, `break`, since other stops can cut a tool call off.
6. Run the tool calls.
7. Append their results as a user message.

The brewer's confirmation belongs at step 6. Async tools also need a manual loop, but they follow a different pattern from this one.